**Q: Raw Zoom frame is one YUV420 buffer. Where do Y, U and V start, and what image format comes out?**

The `convertYUV420ToRGB` function in the Zoom plugin's SDK wrappers guide treats the buffer as planar, meaning the three components are stored one after another. The Y plane begins at `yuvData` itself. The U plane begins `width * height` bytes later, at `yuvData + width * height`. The V plane follows at `uPlane + (width * height / 4)`. The function returns a `QImage` created in `QImage::Format_RGB888`, and it opens like this:

```cpp
QImage convertYUV420ToRGB(const unsigned char* yuvData, int width, int height) {
    QImage image(width, height, QImage::Format_RGB888);

    const unsigned char* yPlane = yuvData;
    const unsigned char* uPlane = yuvData + width * height;
    const unsigned char* vPlane = uPlane + (width * height / 4);
```